Hannah, a QA lead, keeps a long setup script on her laptop and wants her team's cloud environment to run it. She would rather pick the file than paste it, and she wants to read what it prints when a session starts.

Claude Code 2.1.310 made three changes to cloud sessions that fit her task. It added a Choose file button that loads a cloud environment's setup script from a file. It improved the session start checklist to show the setup script's output in a scrolling box. It also changed the cloud environment dialog, which used to list every editor at once. Network access, setup script and environment variables now each open from a row.

Hannah opens the setup script row, uses Choose file to load her script, and reads its output in the checklist when a session starts.